A technology consultant is briefing a client who wants staff to receive Claude's tool links automatically. The client asks a practical question: whose cooperation does this depend on?

Anthropic describes enterprise-managed authorization, announced on June 18, 2026, as working across three groups. Identity providers govern access; Okta was the one supported at launch. MCP providers, the companies whose tools connect to Claude through the Model Context Protocol, support the standard; Asana, Figma, and Supabase were among them at launch. Claude customers deploy the managed connections across their teams; HubSpot, Ramp, and Webflow were named as examples. The consultant can therefore tell the client that it occupies the third role, and that it should check whether its own identity provider and its tools' providers fill the other two.